**When a tool call in Claude Managed Agents stops and waits for approval, does a human have to click something, or can my Rust code make the decision?**

Either works. Under the `auto` permission policy a call can pause, and your application answers it from its session event loop (a beta API under `client.beta()` in the Rust SDK). The decision comes from an approval function that you write, here called `approve`, which asks a person or applies your own rule. It receives the tool's name and its input as a `serde_json::Value`:

```rust
fn approve(name: &str, input: &serde_json::Value) -> bool {
    // Prompt a person, or evaluate your rule against name and input.
    false
}
```

One limit applies to automation: never allow every paused call, and deny when nobody is watching the run.